Near misses, where clicks land in roughly the right area but miss the target, are a symptom covered in Anthropic's May 13, 2026 guide "Best practices for computer and browser use with Claude", which applies to the Claude 4.6 family and Opus 4.7. The likely causes it names are a very small target (a checkbox, icon or toggle), detail lost when downscaling a 4K+ source image, and distortion from forcing a non-native aspect ratio. Its suggested fixes are setting `enable_zoom: True` for dense UIs, capturing at a lower DPI or cropping to the relevant region before downscaling, and preserving the source aspect ratio.